**Why Claude Code's search may turn up files it used to skip**

After updating Claude Code, Fatima asks Claude to find every use of a function name. The results include matches in generated files that never appeared in her earlier searches, and she suspects that she broke something in her project.

A change to Grep, the search tool in Claude Code, may explain it. Claude Code 2.1.334 (December 1, 2026) changed Grep to apply fewer ignore files in some sessions. An ignore file lists paths for tools to skip. With fewer of them applied, Grep can show files that those ignore files used to hide.

The change was described as affecting some sessions, not all of them, so a colleague may not see the same extra matches. Fatima can run `claude --version` to confirm whether she has 2.1.334 or later before hunting for a fault in her repository.